# Recovering from a failed `on-work.sh` run in the OpenShell sandbox demo

The NVIDIA OpenShell demo in the anthropics/claude-quickstarts repository (`managed-agents/self-hosted-sandboxes/openshell`) runs each Claude Managed Agents session's tool calls in its own OpenShell sandbox. A poller on the host, `ant beta:worker poll`, claims work items from a self-hosted environment and calls the script `on-work.sh` once for each item. This how-to covers the case where that script exits non-zero.

**1. Recognize the state.** The poller stops the work item, and nothing retries it. The session stays waiting on its tool call. A new `user.message` sent to that session is rejected with a 400.

**2. Find the cause.** The demo's README gives three examples:

- There is no gateway. The gateway is the local OpenShell service that creates sandboxes and keeps their policies and logs.
- The gateway cannot find the sandbox image.
- OpenShell rejects the policy.

The gateway can be checked with this command:

```sh
openshell status     # expect "Status: Connected"
```

The demo uses OpenShell's Docker driver, so its sandboxes are containers on the gateway's own host. That driver is the only one the demo has been run with.

**3. Fix the cause.** Repair whatever made the script fail, whether that was the gateway, the image or the policy.

**4. Create a new session.** The README's remedy is to fix the cause and then start over with a new session, since the stopped work item is not retried and the old session refuses further user messages.